**An agent could see your worker's variables**

If you run your own worker for self-hosted Claude Managed Agents, look at what its environment variables contain, because agents are able to read one credential when it sits there. Removal from the worker comes first. Replacement follows, using the steps that apply to the sample key, and your environment keys need new values too. The credential in question is the server API key.